# Troubleshooting: a Claude Code PreToolUse hook reports an error but blocks nothing

**Symptom.** You wrote a `PreToolUse` hook, a command that Claude Code runs before a tool call, to stop a certain action. An error message appears on your screen, yet the tool call goes ahead.

**Background.** A `PreToolUse` hook is able to block a tool call before it executes. Claude Code passes it the tool name and the tool's input as JSON on stdin, and the outcome is decided by the exit code that the hook returns:

- `0` lets the call proceed normally.
- `2` blocks the action, and whatever the hook wrote to stderr is returned to Claude as feedback.
- Every other code counts as a non-blocking error: you see it, and nothing is stopped.

**Likely cause.** The hook exits with a failure code other than 2, such as 1. That matches the symptom exactly, since the error is displayed while the call continues.

**Fix.** Exit with code 2 on the path that should block, and write the reason to stderr:

```bash
echo "This action is not allowed in this project." >&2
exit 2
```

The stderr text matters because it tells Claude why the action was blocked, which lets it adjust.

**If the hook shows no effect at all.** Run `/hooks` in Claude Code and see whether the hook is listed. The list can only be viewed, not edited, so fix a missing or wrong entry in `settings.json`.